Staff at a tea importer submit wish lists of add-ons for Claude in Slack, and a developer wants to triage them by origin before automating anything.

Origin decides eligibility in the Claude Tag API (beta, Claude Enterprise organizations only), where plugins are added to a Bundle, the instructions and access attached to Slack channels or workspaces. The requests sort this way:

* **Owned by the organization:** passes the owner condition.
* **Published by Anthropic:** passes it too. If the plugin comes from a marketplace that Anthropic publishes, the organization must not have hidden that marketplace, and some of these plugins need the marketplace added or the plugin approved in claude.ai beforehand.
* **A member's own plugin:** can't be added.

A plugin that fails any of these makes Update Bundle Plugins return `400` with `plugin_not_available` and store nothing. Further conditions, such as content scanning, still apply.